A team lead notices that a colleague uploaded a half-finished draft as a revision of a shared skill on the Claude platform, and he wants that one revision removed. The beta Skills API handles this with Delete Skill Version, which uses the `DELETE` method on the path of the individual version:

```
DELETE /v1/skills/{skill_id}/versions/{version}
```

He substitutes the skill's identifier for `{skill_id}` and the draft's version for `{version}`. The path is identical to the one used by Get Skill Version, `GET /v1/skills/{skill_id}/versions/{version}`, so the HTTP method alone separates reading a version from deleting it. If he is unsure which version is the draft, List Skill Versions at `GET /v1/skills/{skill_id}/versions` lists the versions of the skill.